**Field guide to event names in Claude Managed Agents**

Everything that passes between an application and a Claude Managed Agents session (beta, header `managed-agents-2026-04-01`) is an event. The application follows the session by opening its event stream, steers, interrupts or redirects it by sending events while it runs, and replies when it pauses for input. The type string on an event says what kind it is.

*How to read a type string.* Session event types take the form `{domain}.{action}`. In `agent.message`, the domain is `agent` and the action is `message`. In `session.status_idle`, the domain is `session` and the action is `status_idle`.

*Outbound, from your application to the agent:*

| Type | Purpose |
| --- | --- |
| `user.*`, such as `user.message` | Starts a session and steers it as it progresses |
| `system.message` | Appends system-level context |

*Inbound, from the session to your application:*

| Family | Example |
| --- | --- |
| Session events | `session.status_idle`, `session.error` |
| Agent events | `agent.message` |
| Span events | The third family that the session emits |

Taken together, the three inbound families report what state the session is in and how far the agent has progressed.

*A lookalike to keep apart.* Webhooks have their own set of event types, separate from those on the session stream, and some names are spelled differently. A webhook reports the idle status as `session.status_idled`, with a final "d", while the stream calls it `session.status_idle`. A handler that compares a webhook's type with the stream's spelling won't match, and the same is true in reverse.